Memory store files in idle sandboxes are saved during a pause that belongs to every Docker Compose redeploy of an old self-hosted Claude Managed Agents release. The pause comes before `docker compose stop sandbox` and lasts 2 minutes by default. A stack with its own setting calculates the length instead: 1 minute more than what the new `.env` gives for `CMA_SANDBOX_MAX_IDLE`.